**Look narrowly, widen on a miss, report what was found**

An efficient research agent starts with tight search terms, prints only the lines it needs, broadens its search when the first attempt misses, and carries its findings into the final answer. When Claude Opus 5.6 reads more than a non-coding task requires, one passage at the start of the system prompt asks for that behavior. Coding work is the exception, where Anthropic doesn't recommend this focused-research text:

```text
Keep each tool output small. Use narrow search terms and print only the few lines or the one section you need. Widen only if the first look misses. The reader sees only your final answer, not your research, so anything you found and left out is lost to them.
```